**`plugin_limit_exceeded`: what exactly triggers it?**

Two conditions have to hold in the same Claude Tag API request (beta, Claude Enterprise only). The request adds a plugin, meaning one that the Bundle doesn't already hold, and its `plugin_ids` list has more than 200 distinct IDs. The response is then `400` with `plugin_limit_exceeded`.

Length alone doesn't cause the error. Take a Bundle that holds 215 plugins. Sending all 215 back unchanged passes this limit, and so does shortening the list to 205. Swapping one of the 215 for a new plugin fails, because that request adds a plugin and still carries more than 200 distinct IDs. Since an update removes every plugin that you leave out, shorten the list with care.